The Usage and Cost API on Claude Platform became a legacy API on October 29, 2026. Four endpoints of the Claude Enterprise Analytics API received the same status that day: `usage_report`, `cost_report`, `user_usage_report`, and `user_cost_report`. All of these remain supported. Two guides explain how to move an existing integration: "Migrate from the Usage and Cost API" and "Migrate from the Claude Enterprise usage and cost reports".